**Decision guide: matching a construction task to the Assemble Pro plugin**

Someone browsing the Claude marketplace for help with construction work can compare their task with what the Assemble Pro plugin is listed as doing. The questions below follow that listing.

*Is the task takeoff or estimating?* These are the two kinds of construction work that Assemble Pro is listed for. Takeoff means measuring quantities from drawings, and estimating means working out the price of a job.

*Do drawings need to be measured, and are they PDFs?* According to its listing, the plugin measures PDF drawings. An estimator who holds a plan set as PDF files has the kind of input that the listing describes.

*Where should the prices come from?* Assemble Pro is described as pricing jobs "from your library," which means the library belonging to the user.

*Does the job end in an estimate that goes out to someone?* The listing covers both building estimates and sending them, and it says that this happens in Assemble.

*Who makes the plugin, and what label does it have?* The maker is Assemble Pro, the same name as the plugin itself. In the Claude marketplace the plugin is marked as Anthropic verified.